More challenging and creative worksheets and more reliable answer keys were the consistent results that one K-12 education company saw from Claude in its A/B testing. Anthropic's case study reports this without identifying the Claude model version involved. The company's founder, Adeel Khan, singled out accuracy, speed and the ability to understand complex educational concepts as the areas where Claude stood out. Both the tests and the assessment belong to MagicSchool.